**Q: I think I've configured Claude Models on Google Cloud (Anthropic managed). How can I be sure Claude Code is really using it, locally and in CI?**

Run two checks. First confirm the provider: start `claude`, type `/status` at the Claude Code prompt, and make sure the `API provider` line contains `on Google Cloud`. Once it does, send any prompt. A reply shows that your credentials and IAM role work.

In a CI job, use the command-line equivalents:

```bash
claude auth status --text
claude -p "hello"
```

The first command gives you the `API provider` line to inspect, and the second sends the test prompt. If `on Google Cloud` is missing or Claude Code reports an error, troubleshoot the provider setup.